**Q: A few of our Access Transparency events contain an ID starting with `uprof_`, but most don't. What is it?**

That is the `user_profile_id` field, a string in tagged ID format (`uprof_...`). On an `anthropic_access` activity in the Compliance API Activity Feed, it names the user profile that the accessed or preserved content was created under. It describes the content, not the Anthropic employee who viewed it, whose identity is not disclosed.

The field is present only when the content was created under a user profile. Events about content created without one leave it out, which explains the mix you see. Treat `user_profile_id` as optional in your schema.